Twinkle Hub, the open data service listed in the Claude marketplace, says in its listing that results carry the date range it actually holds. When a query matches nothing, Twinkle Hub reports that the query found nothing within the collected range. The stated aim is to avoid letting a user conclude that the event never happened.